Each night a shell job for a mushroom-foraging newsletter sends reader questions to Claude Fable 5.2 with curl and marks a question answered whenever the HTTP status is 200. Some questions marked as answered turn out to have no usable reply.

The status code cannot reveal this case. Safety classifiers on `claude-fable-5-2` may decline a Messages API request, and a decline still comes back as HTTP 200. The signal lives in the JSON body: the `stop_reason` field, which reports why the response ended, holds `"refusal"`. The job has to read that field, using `jq` because regex tools such as `grep` and `sed` break on quotes, escapes and multi-line JSON strings.

```bash
# $response holds the JSON body returned by curl
stop_reason=$(echo "$response" | jq -r '.stop_reason')
if [ "$stop_reason" = "refusal" ]; then
  echo "declined: leave this question unanswered"
fi
```